An app might greet a returning person as a new user if they deleted their old Claude account and made another, because every new Claude account receives a new ID. Their original account with the app is still open, and Anthropic shouldn't be relied on to have notified the app, yet they may have no way to log in. Setting up a second login like a password in each app beforehand avoids this. The warning applies to anyone who signed up for apps using the beta feature Sign in with Claude.